**Could we preload every sandbox with all customers' tokens and let the agent choose?**

*It would simplify our warm pool: the agent reports who it's working for and grabs the matching one.*

That design breaks two sandbox rules for Linked billing (Claude Platform OAuth, a Beta Service), where each customer's OAuth access token bills that customer.

First, a sandbox receives the token of the single customer it serves and no others. Whoever holds an access token can bill its customer until the token expires.

Second, the sandbox doesn't get to say who that customer is. Your back end works it out from the sandbox's own identity, such as its pod identity, and never from a value the sandbox sends. Look up the customer for that identity, then deliver that one access token.